**The anthropic-beta header with .proxied and fallbacks**

The `anthropic-beta` header is needed by fallbacks in `ClaudeForFoundationModels`, Anthropic's beta Swift package for Apple's Foundation Models framework. Fallbacks are the models, set with `fallbacks:` on `ClaudeLanguageModel`, on which the API retries a declined request. With `.proxied` authentication, requests pass through your own backend, a relay at `baseURL` that adds the credential server-side. An app that combines `.proxied` with fallbacks has to run a relay that forwards `anthropic-beta`.